**Does the Tiniest Cloud plugin handle visual style, or only deployment?**

It addresses visual style too, through a component called `tiny-design`. According to its description in the Claude marketplace, `tiny-design` covers how apps, websites, dashboards, presentations and forms built for Tiniest Cloud should look and feel. The topics it names include a direction chosen for the product and its industry, palette and type, layout and balance, and motion. Building projects and deploying them to Tiniest Cloud is the job of a separate component of the same plugin, named `tiny`.